**Q: Am I right that Netomi uses a Claude model to reason about a brand before any customer shows up?**

Yes. Puneet Mehta, Netomi's Founder and CEO, said that Claude Fable 5.2 was among the models Netomi used for primed reasoning, its name for working through much of a brand's complexity in advance. His wording places Claude Fable 5.2 among several models used for this job, so it is not described as the only one. The conclusions from that advance work are kept in Netomi's digital world model, a structured graph of the brand's products, content, policies, and actions and how they relate. Both technologies are part of Netomi's Agentic Digital Experience (ADX) product.